A developer browsing GitHub for Claude examples opens a file full of claim forms, dollar limits and hourly repair rates, and wonders whether she can quote them to her brother, who is disputing an auto claim. She should not. The file is `cost_optimization/assets/policy_manual.md` in the `anthropics/claude-cookbooks` repository, and it is sample data. It is written as an internal auto claims adjudication manual for a made-up company, "Acme Insurance", complete with a document ID (CLM-ADJ-2024.3) and an effective date of January 1, 2024.

The details look official, but they are illustrative. Form numbers such as CLM-POL-9, thresholds such as $10,000 for a sworn Proof of Loss, the 20% yearly depreciation on batteries and the $78/hr body labor cap for Region 1 are not real insurance rules. Her brother needs his own policy and insurer for an answer.